**Limits of `default_config.permission_policy` as an approval switch**

`default_config.permission_policy` (Java, PHP: `defaultConfig.permissionPolicy`; C#, Go: `DefaultConfig.PermissionPolicy`) holds the toolset-wide permission policy in Claude Managed Agents on Amazon Bedrock (beta). Setting it to `{"type": "always_ask"}`, which makes calls wait for approval, doesn't cover every tool. The per-tool entries in `configs` (C#, Go: `Configs`) carry policies that override the toolset's. An entry that you read from the agent and send back also retains the policy it had, whatever the toolset now says. Each entry that names another policy therefore needs `{"type": "always_ask"}` as well.